**What comes back when a skill's versions are listed**

Code that parses a reply from the Claude API's beta List Skill Versions endpoint has two things to read at the top level of the JSON body. The first is the results themselves, an array whose elements have the type `BetaSkillVersion`; it sits under the key `data`. The second is the pagination marker, a string token or `null`, found under the key `next_page`.